**Q: I'm mid-conversation in Claude Code and want to use `/resume` on a background session that's still running. What happens to the chat I'm in now?**

From v2.1.285, `/resume` moves your current conversation to the background and attaches this terminal to the running session. Claude Code prints `Opening "<title>", running in the background (<id>)`. Press `←` on an empty prompt to return to agent view, which also lists the conversation you left.

The switch depends on the current conversation being able to move to the background. When it can't, for example because you're already attached to a background session or session persistence is off, `/resume` prints how to open or stop the running session instead.